Fatima and a colleague are brainstorming campaign slogans in one thread of their marketing channel. Claude's unprompted answers are welcome everywhere else in the channel, but in this thread the two of them want to think aloud without interruption.

Claude Tag can be quieted for a single thread, so Fatima has no need to touch the channel's Respond automatically setting, which governs untagged replies for everyone. She has two options, both sent inside the thread. The first is a message to Claude:

```
@Claude only respond when I @-mention you.
```

The second is a short command:

```
!mute
```

`!mute` quiets that thread only, and sending `!unmute` reverses it. Fatima should avoid the similar-looking line "@Claude only respond when someone @-mentions you.", because that one turns off untagged replies for the whole channel.